An engineering team's help channel has turned into a place where people also chat and think aloud. Claude Tag keeps answering messages that were meant for colleagues. Jonas, a developer with no special role in the channel, would prefer that Claude speak only when someone calls on it.

The channel's Respond automatically setting decides whether Claude Tag answers messages that do not tag it. Anyone in the channel can turn it off by asking, so Jonas can do this himself with a message to Claude. Claude then becomes mention-only in that channel. The change affects the whole channel, and it alters what requesters have to do: they now include @Claude in their posts to get an answer from Claude. Jonas tells the team about the new habit after making the request.